**Finding where a short Operations page came from**

To learn which site and production day a report covers, when it was generated, and whether it changed anything, a reader looks at the top. There the text says "Generated from the morning-plant-pulse run of <date>. Read-only, nothing written to any system." To locate the underlying figures and their row counts, the reader goes to the bottom, where the placement line also appears. These two places are the header and footer of the short Operations page in the Claude for Manufacturing plugin's morning-plant-pulse skill.